Translating content and handling localization projects, translation jobs and quality issues from inside an AI assistant is the purpose of one plugin in the Claude marketplace. That plugin takes the form of an MCP server and carries the name of the platform whose tools it exposes, Smartling. Its listing summarizes the offer this way: "Translate content and manage Smartling projects, jobs, and quality issues directly from your AI assistant."